**Getting an MP4 from raw Zoom YUV frames**

An MP4 can be made from raw YUV video by describing the input to ffmpeg and passing `-c:v libx264` for the output. The description is needed because raw YUV files have no header. For a file with example dimensions of 1280x720, the command is:

```cmd
ffmpeg -video_size 1280x720 -pixel_format yuv420p -f rawvideo -i output.yuv -c:v libx264 output.mp4
```

Developers working with the Zoom Meeting SDK for Windows find this conversion in the zoom-meeting-sdk-windows skill, which belongs to the partner-built Zoom plugin in Anthropic's knowledge-work-plugins repository.